Do the data-retention terms for schema-following responses reach tools too? On Claude Platform they do for one kind of tool use. The JSON schema alone is cached, for at most 24 hours after it was last used, while prompts and outputs go unstored and Covered Models carry restrictions. That is the qualified Zero Data Retention (ZDR) eligibility of structured outputs, and it also covers the tool feature built on the same grammar pipeline: strict tool use, set with `strict: true` on tools.